**Fixing the opening words of a response in the Claude API**

To constrain how a reply begins, a developer can write the first part of it and let the model carry on directly from there. For a multiple-choice question, the `messages` array might end with the entry below, so that the response picks up right after the open parenthesis.

```json
{"role": "assistant", "content": "The best answer is ("}
```

Not every model accepts this. Where it is unsupported, a call to create a message with a trailing partial `assistant` response fails with a 400 error. The Claude API's name for the technique is prefill.